**Sending "Hello from Azure" to `claude-opus-5-6` from a pod**

To send a first message from an AKS (Azure Kubernetes Service) pod in Python, the client needs a function that returns a Microsoft Entra token (here `fetch_entra_token_via_federation`, defined by the workload) and IDs for the federation rule, organization, service account and workspace. Three IDs are read with `os.environ[...]`, while the workspace ID uses `os.environ.get`. All five arguments go to the Anthropic SDK's `WorkloadIdentityCredentials`.

```python
import os

import anthropic
from anthropic import WorkloadIdentityCredentials

client = anthropic.Anthropic(
    credentials=WorkloadIdentityCredentials(
        identity_token_provider=fetch_entra_token_via_federation,
        federation_rule_id=os.environ["ANTHROPIC_FEDERATION_RULE_ID"],
        organization_id=os.environ["ANTHROPIC_ORGANIZATION_ID"],
        service_account_id=os.environ["ANTHROPIC_SERVICE_ACCOUNT_ID"],
        workspace_id=os.environ.get("ANTHROPIC_WORKSPACE_ID"),
    ),
)

message = client.messages.create(
    model="claude-opus-5-6",
    max_tokens=1024,
    messages=[{"role": "user", "content": "Hello from Azure"}],
)
print(next(block.text for block in message.content if block.type == "text"))
```